Amara inherits a project-tracking tool server. It stores each user's working draft under the connection's identifier, and its login flow files a temporary secret under that same identifier. She needs a replacement for each.

SEP-2567 (created 2026-03-11, status Final) removes sessions from the Model Context Protocol (MCP), and its automated survey of 1000 randomly sampled open source MCP server repos covers both cases. In the survey, 2.5% kept session-keyed application state, which migrates to explicit handles (IDs returned by a `create_*` tool and passed to later calls) or to the auth principal. Another 0.5% used the session for auth binding, such as JWT claims or a PKCE verifier keyed on the session; the replacement is a server-generated nonce or the token subject. Amara re-keys the drafts by handle or principal and keys the PKCE verifier on a nonce that her server generates.